**Can I paste plain text with spaces into a Claude Code pre-fill link?**

*I'm generating links to claude.ai/code from a script. I assumed I could just drop the sentence "Fix the login bug" after `prompt=` as is.*

Don't paste it raw. Every value you pass in a claude.ai/code pre-fill query parameter has to be URL-encoded, so the spaces in your sentence become `%20`. A correctly built link looks like this:

```text
https://claude.ai/code?prompt=Fix%20the%20login%20bug&repositories=acme/webapp
```

Opening it brings up the form for a new Claude Code cloud session with "Fix the login bug" in the input box and the `acme/webapp` repository already selected. Have your script encode each value, including the repository and environment ones, before it assembles the URL.